Claude Code's `telemetry` mod, which records first-party analytics for built-in and official plugins, is not intended for installation, and it is not intended to be loaded with `--plugin-dir`. Its folder does contain a manifest. The purpose of that manifest is to make the folder read like every other plugin's, and it does not make the mod able to stand alone.